One thousand per organization is the cap on agent jobs scheduled by cron in Claude Managed Agents. Each is timed to the minute with a five-field POSIX expression such as `0 7 * * 1`, paired with an IANA timezone like `America/Los_Angeles`, and daylight saving changes are handled by wall-clock time. These rules and the limit of 1,000 belong to scheduled deployments.